After your Go code runs the tools Claude asked for, the outputs go back to the Claude API as `tool_result` blocks inside a user message, with all results in one turn. The Anthropic Go SDK creates each block from a tool call ID, the content and an error flag through `anthropic.NewToolResultBlock`. Collect the blocks in a slice and spread it into the variadic `anthropic.NewUserMessage`.

```go
toolResults := []anthropic.ContentBlockParamUnion{}
// for each tool_use block:
toolResults = append(toolResults,
    anthropic.NewToolResultBlock(block.ID, result, false))
// after all tools have run:
messages = append(messages, anthropic.NewUserMessage(toolResults...))
```